**Does a plain read of Claude's IP allowlist need the beta header, or is that just for updates?**

Reads need it too. The IP allowlist Admin API is in beta, and every request to `/v1/organizations/ip_allowlist`, whether `GET` or `POST`, must carry the `anthropic-version` header and this beta header:

```
anthropic-beta: admin-ip-allowlist-2026-10-22
```

You set the beta header yourself when you build the HTTP request directly. The SDK and the `ant` CLI send it for you, which is why this Python SDK call never mentions it:

```python
import anthropic

client = anthropic.Anthropic()
allowlist = client.beta.organization.ip_allowlist.retrieve()
```

The same holds for `client.beta.organization.ip_allowlist.update()`, the method that replaces the list.